# Lab exercise: schema enforcement on Claude Sonnet 5.6

**Background.** Structured outputs make a response follow a schema, and strict tool use does the same for a tool call. Claude Sonnet 5.6 changes both features at two points: when the API reads the schema and when the response ends.

**Part 1: the schema.** A recipe parser written for Claude Sonnet 5.5 marks its optional cook-time field with the keyword `nullable`. Send that schema to Claude Sonnet 5.6 with structured outputs, then again with strict tool use.

*Expected result:* a 400 error. `nullable` is not part of JSON Schema, and Claude Sonnet 5.6 refuses most keywords of that kind. Acceptance by Claude Sonnet 5.5 proves nothing here. Remove or replace the keyword, then scan the rest of the schema for other nonstandard ones.

**Part 2: the response.** The parser hands every response straight to its JSON decoder. Explain why that is unsafe on Claude Sonnet 5.6, and reorder the steps.

*Expected answer:* on rare occasions a response fails to match the schema and can end with the stop reason `schema_enforcement_failed`, a value that Claude Sonnet 5.5 never returns. The safe order is:

1. Read the stop reason.
2. Handle a failure if there is one.
3. Only then parse the JSON or run the strict tool call.

**Part 3: the platform.** The parser is also deployed on Amazon Bedrock. Will the check from Part 2 catch a mismatch there?

*Expected answer:* no. Amazon Bedrock returns an error in place of that stop reason, so the deployment needs error handling for the mismatch. Bedrock has a second difference worth noting for any computer use code in the same project: `computer_20251124`, a tool that Claude Sonnet 5.5 accepts there, draws a 400 error from Claude Sonnet 5.6.